**Decision Guide: When marketing-monday Proceeds and When It Stops**

Anthropic's Small Business plugin includes marketing-monday, a skill that produces a weekly growth brief. Its instructions use gates, points where an action depends on the business owner. This guide sorts the common cases.

**Is the task reading growth data?** Proceed. The first step runs the `growth-pulse` skill, pulling every connector in one parallel batch to report channel trend, funnel conversion, campaign return, product performance, and sentiment. The step has no gate: "Reading data is not an approval-worthy action." Each view carries a status, and missing data is marked "n/a."

**Does the task involve Mailchimp?** Read only. Mailchimp provides campaign analytics with revenue attribution and audience-growth numbers, and its `get_capabilities` call needs `user_request` and a `category`. Nothing is drafted or sent from the brief, and the attributed revenue stays a separate email-channel claim beside the platform and CRM numbers.

**Is a review reply ready to post?** Stop. Nothing posts publicly until the owner has read it, one review at a time. A merged brief does not become blanket approval to reply on the owner's behalf.

**Is the list of customers who have gone quiet worth working?** Redirect. The skill tells Claude to point at `/reactivate` rather than start win-back drafts inside the brief.

**Has a competitor done something material?** Report it and stop. Findings are dated, observed facts and inferences are labeled separately, and an inference is never presented as an observation. Nothing acts on the intel, because a price move or a campaign is the owner's decision. When nothing material changed, the quiet week is reported in three lines with no padding.